**Q: I skimmed the tool list for Cotality's MCP server and it looked like about twenty tools, sorted by some kind of prefix. Is that accurate?**

Yes. Cotality's MCP server, as listed in the Claude marketplace, has 21 tools, and every tool name begins with one of six prefixes: `at-`, `clip-`, `hazard-`, `pd-`, `pr-` and `pv-`. The groups are uneven in size. Nine tools start with `hazard-`, five with `pr-`, three with `at-`, two with `clip-`, and one each with `pd-` and `pv-`. A full name joins the prefix to an action, as in `hazard-get_flood_risk`, `pr-get_market_trends` or `clip-find_property_by_address`.